Some healthcare data, such as clearinghouse 835s and eligibility data, never leaves the customer's network. For that kind of data, the anthropics/healthcare repository on GitHub sets aside a place for MCP (Model Context Protocol) servers that the customer hosts and deploys as standalone units. That place is the `servers/` folder at the root of the repository, whose README reports that no server source has been added so far.